**Q: Channel or workspace: how far does a Claude Tag Bundle reach in each case? And what's a "target"?**

A Bundle is a named set of access for Claude, and every time you attach one somewhere in Slack, that attachment is called a Bundle target. The reach depends on where you attach it. Put a Bundle named Support tools on your support channel, and Claude can use it in that channel. Put it on the workspace, and Claude can use it throughout the workspace, private channels and public channels alike. The Claude Tag API (beta, Claude Enterprise organizations only) creates both kinds, with the target types `slack_channel` and `slack_workspace`.